**An employee left last month but still shows on my Claude Academy dashboard. Shouldn't the sync have removed her?**

*My job calls the Admin API daily with `updated_at_gte`, and I expected some kind of removal record.*

That filter sends none. `updated_at_gte` narrows your Claude Enterprise organization's list of enrollments (each a member's record in a course) to those changed since a timestamp, and it doesn't report an enrollment that leaves the list. A member leaving the organization is one such case, and a member deleting their Claude Academy data is another.

There are quieter gaps as well. If she rejoins, the filter might not return her enrollments. It also might not return an enrollment after an email address or a course title changes, so stored values for those can go stale.